# How to keep your API key out of the repository when using the Claude Code Base Action

The Claude Code Base Action (`anthropics/claude-code-base-action`) runs Claude Code in GitHub Actions, and a workflow can pass it an Anthropic API key through the `anthropic_api_key` input. Its README gives a firm warning about that key: "Never commit API keys directly to your repository! Always use GitHub Actions secrets." A secret is a named value saved in the repository's settings, which the workflow refers to by name so that the value itself stays out of the file.

## Save the key

1. Open the repository's Settings.
2. Go to "Secrets and variables" → "Actions".
3. Click "New repository secret".
4. Enter `ANTHROPIC_API_KEY` as the name.
5. Paste the API key as the value.

## Point the workflow at it

Write the input as a reference to the secret:

```yaml
# ✅ CORRECT - Uses GitHub secrets
anthropic_api_key: ${{ secrets.ANTHROPIC_API_KEY }}
```

A literal key in the workflow file is exposed, and the README marks this form as something never to do:

```yaml
# ❌ WRONG - Exposes your API key
anthropic_api_key: "sk-ant-..."
```

## Treat other credentials the same way

The Anthropic key is one case of a wider rule. According to the README, every sensitive value belongs in GitHub secrets, and it names API keys, access tokens and credentials among them. It adds a recommendation about lifetime: whenever a short-lived token is possible, use one.